Every refund that a ticket-resale app issues must be approved by a staff member first. The developer has given Claude a refund function through the Claude API and is deciding who should actually call it.

With client tools, Claude only asks. Its response contains `tool_use` blocks, and the application runs each requested tool and replies with `tool_result` blocks, reporting errors the same way as successes. There are two ways to do this. The SDK's tool runner executes the tools and returns the results without hand-written plumbing. Writing the handling yourself is meant for cases that need custom control over tool execution.

A human approval step between Claude's request and the refund is that kind of control, so this developer writes the loop by hand. For the app's read-only seat-map lookup, which needs no special handling, the tool runner would be the simpler choice.